**`--load-warmup` in MCP Inspector load tests**

`--load-warmup <sec>` makes an MCP Inspector load test run for that long first, over the same connections, and excludes those calls from every figure. `--load-duration` and `--load-requests` limit only the measured part, and the summary's `warmup` block reports what the warm-up ran. Should the warm-up stop early, the run ends there with nothing measured. The flag is refused alongside `--load-steps` and `--load-ramp`, since the first stage of those runs already serves as a warm-up.

```bash
mcp-inspector --cli <server> --method tools/call --tool-name search \
  --tool-arg query=mcp --load --load-warmup 1 --load-duration 6
```